Twenty percent fewer security alerts from the start, and as much as 40% fewer over time, is the reduction Anthropic's case study attributes to one LLM-powered feature. It achieves this by sorting real security issues from false positives, and its accuracy is checked against evaluation suites holding thousands of findings that were classified in advance. The feature is Semgrep's noise filtering, part of a set of capabilities that Semgrep runs on several large language models, Claude among them.